Plans to "try one key now and change it later" don't work for a workspace on Claude Platform on AWS. After an AWS KMS key is attached, the workspace can neither drop it nor take another in its place, and if the key gets deleted, the data under it is beyond Anthropic's ability to recover. These limits come with customer-managed encryption keys, abbreviated CMEK, and they begin when the key is attached.